**Q: I've built dashboards for years and sort categories by value, except for things like months, which I keep in calendar order. Does Anthropic's data-visualization skill agree? What else does it say about layout?**

It agrees. The skill, part of the Data Analyst plugin in anthropics/knowledge-work-plugins, says to sort categories by value rather than alphabetically, unless they have a natural order such as months or stages. Its layout principles also ask you to reduce chart junk, meaning gridlines, borders and backgrounds that don't carry information should be removed. On spacing, the skill says "White space is good": charts should not be crammed together, and each visualization should have room to breathe.